**Looking back and looking outward: two uses of Daffy MCP compared**

Daffy MCP, listed among the plugins in the Claude marketplace, lets users check their Daffy fund, donations and charities from inside Claude. Daffy is a donor-advised fund. Two of the uses in the plugin's listing point in different directions: one examines the member's own record, and the other examines organizations the member might support.

| | Giving history | Charity search |
|---|---|---|
| Heading in the listing | "See your giving history" | "Find the right charity" |
| What it covers | The member's donations and contributions | 1.5M+ US nonprofits |
| Ways to ask | Donations by year or by charity | Search by name or cause, or a lookup by EIN |
| What comes back | Donations, contributions to review, and a fund statement exported as CSV for tax time | Mission, location, website and Daffy profile |
| Tools with matching names | `list_donations`, `list_contributions`, `get_statement_csv` | `search_charities`, `get_charity` |

A member who wants to know what they gave to a particular charity is asking a history question. A member who wants that charity's mission or website is asking a search question, and can start from its name, its cause or its EIN.

The five tools in the table are part of a set of eight. The remaining three are `get_fund_balance`, `get_portfolio` and `cancel_donation`. In the order the listing gives them, the full set is `cancel_donation`, `get_charity`, `get_fund_balance`, `get_portfolio`, `get_statement_csv`, `list_contributions`, `list_donations` and `search_charities`.